**`allowed_tools` / `allowedTools` (Claude Agent SDK)**

`allowed_tools` in the Python Agent SDK, spelled `allowedTools` in the TypeScript Agent SDK, is an option that takes a list of tool names. Listing a tool there auto-approves it with no prompting, which lets the agent run autonomously. An agent that fixes failing tests might list `Read`, `Edit`, `Bash`, `Glob` and `Grep`:

```python
from claude_agent_sdk import ClaudeAgentOptions

options = ClaudeAgentOptions(
    allowed_tools=["Read", "Edit", "Bash", "Glob", "Grep"],
)
```